Does a new result change what a builder should do today, or is it lab-only? A "so what" line answers that for each group of findings in the weekly brief, next to a single paragraph of synthesis and the 2-3 strongest sources. The groups are formed by theme instead of by where the posts appeared, and each heading states the claim or shift itself. These rules come from steps two and three of the Field monitor prompt in Claude Managed Agents.